**The `signature` on an empty thinking block (Claude API)**

`signature` is a field on the thinking blocks that the Claude API returns, and its presence is what makes an empty thinking block valid. A block with no reasoning text but with a signature is a proper part of the assistant turn. When the conversation continues, send it back in `messages` the same way as every other block. Such blocks are common, since many Claude models default to the `"omitted"` display mode, which returns a signature without text.